Someone who owns a 3D printer and needs a bracket, a box or a spacer can get a printer file for it by describing the part to Claude. The result is an STL or 3MF file. The plugin in the Claude marketplace that provides this route from description to file is named 3D Print Designer.